**Can't find the web search group to cap it**

*I want to limit web search for one Claude workspace. Listing its rate limits shows only the two model groups we capped earlier. Does that mean web search can't be limited there?*

Not necessarily. By default, the workspace listing in the Rate Limits API leaves out every group that has no override yet. Ask for inherited values too:

```python
client = anthropic.Anthropic()

for entry in client.organization.workspaces.rate_limits.list(
    "wrkspc_01JwQvzr7rXLA5AGx3HKfFUJ", include_inherited=True
):
    print(entry.group.type, entry.rate_limit_id)
```

This Python SDK call returns the groups you can set limits for, each with the `rate_limit_id` the update needs. If a `web_search` entry appears, use its ID; the one limiter type you can set on it is `tool_uses_per_second`. Setting limits isn't available on Claude Platform on AWS.